**Is the bash tool class called the same thing in the Claude SDKs for Java, C# and PHP?**

*I maintain snippets for all three and keep second-guessing the imports.*

The name is `ToolBash20250124` in each of them. The namespace and the construction syntax differ.

Java, from `com.anthropic.models.messages`, uses a builder:

```java
.addTool(ToolBash20250124.builder().build())
```

C#, from `Anthropic.Models.Messages`, uses a constructor:

```csharp
Tools = [new ToolBash20250124()]
```

PHP does too, shown here with the full namespace:

```php
tools: [new \Anthropic\Messages\ToolBash20250124()]
```

All three declare the Claude API's built-in bash tool, whose JSON form is `{"type": "bash_20250124", "name": "bash"}`. No input schema is passed, because it is built into the model. Your code still executes the commands that Claude returns, and it should treat them as untrusted.